**Q: Where in the Claude API can I check who one of our organization's Plugins is meant for?**

That information is held in the Plugin's installation settings. For an organization-owned Plugin, the installation settings say which members the Plugin is for. The List Plugin Installation Settings endpoint returns them:

```
GET /v1/organizations/plugins/{plugin_id}/installation_settings
```

The settings come back with the most recently created first. This endpoint is described for organization-owned Plugins. For a Plugin that a member owns, the Claude API has a different endpoint, List Plugin Shares (`GET /v1/organizations/plugins/{plugin_id}/shares`), which lists the shares that the Plugin's owner has given.